Worried about being caught off guard, a moving-company quoting platform's developer sketches a plan to regenerate all stored snapshots whenever the signature key changes. For the Access Transparency transparency log (beta), neither the worry nor the regeneration applies to planned rotations. Anthropic announces one, with its switch date, in the published key fingerprints at least 30 days in advance. Saved checkpoints, the log's signed commitments to its entries, continue to work as starting points, because the append-only proof to a newer checkpoint does not depend on which key signed the saved one. Archived checkpoints continue to verify since earlier keys remain in the verifier key set. Users of `axt-verify` upgrade on the switch date to the release carrying the new key, and pass an archive signed by a retired key with `--from-trusted`.